Network, audio and video outcomes from the Zoom Probe SDK should be judged against explicit thresholds, defined for each output signal: `allow`, `warn` and `block`. Those thresholds belong to a readiness policy that should be specific to the product and carry a version, for example `policy_version=2026-02`. This is the advice of the probe-sdk skill, part of the partner-built Zoom plugin in the anthropics/knowledge-work-plugins repository.